Members of a Claude for Government organization can find themselves moved elsewhere at their next sign-in after an administrator deletes or lowers a group-based sign-in rule that points to that organization. The rule in question matches on an identity provider group and appears in the list under the label **Anyone with IdP group**. A move ends active sessions and costs the person their seat and role in the organization they leave, so check who is affected before removing or demoting that entry.